# Five mistaken beliefs about the Claude API wait tool

The wait tool (`"type": "wait_20261101"`, `"name": "wait"`) lets Claude wait for an async tool call. An async call is a custom tool call that the application first answers with a running result and later with late results. It needs a model that supports async tools.

**"Claude calls `wait` only when something is running."** Once the tool is in `tools`, Claude can call it in any response, even with no call running, and the application has to answer. It also counts as one of the request's tools. Where forced tool use is allowed, a `tool_choice` of `any` can select it and one of `tool` can name it.

**"The entry can be added when the first slow call appears and removed afterward."** Add it on the conversation's first request and keep it on every later request that sends `tools`. A later addition changes `tools`, which affects prompt caching and preserved thinking. As long as `messages` include a running result or a late result, the entry is required, even after every call has ended.

**"My own tool called `wait` will do."** It doesn't count as the wait tool, and the two can't share `tools`. The custom tool needs a different name.

**"A wait call can be answered with `"status": "running"`."** It can't. The answer is an ordinary `tool_result` block in the next `user` message, and any late results go in that same message.

**"Whatever Claude writes before waiting shows up as text."** Text that Claude produces before a `wait` call doesn't always reach the application as a `text` block.